**Q: Is TRES Finance's Balance Trends basically the Asset Balances report with a before-and-after comparison added?**

Yes, that describes it well. Balance Trends (API type `BALANCE_TRENDS`, category Balance Reports) compares the current snapshot to the previous data collection cycle. Its five pivot tabs match those of Asset Balances: By Asset, By Wallet, By Platform, By Position and Cost Basis. A sixth tab, raw_data, has 40 columns. On top of everything in Asset Balances, it adds four trend columns: Previous Amount (T), Previous Fiat Value ($), Amount Change (T) and Fiat Value Change ($), where T marks token units and $ marks dollars. These details come from the report catalog in the `tres-report-advisor` skill of the TRES Finance plugin for Claude Code.